**How many blocks can I mark with `cache_control` in one Claude request, and why would I want more than one?**

Up to 4. Each marked block is a cache breakpoint, and there are three reasons to use several in Claude's prompt caching:

- Parts of the prompt change on different schedules. Tools might rarely change while context gets updated daily, so each section can be cached separately.
- You want tighter control over precisely which content is cached.
- A growing conversation may move your breakpoint 20 or more blocks past the last cache write, beyond what the backward search covers, and an additional breakpoint secures the hit.

If you also use automatic caching (a top-level `cache_control` field), it occupies one of those 4 slots.